**I've always assumed that whatever my company sends to Claude through the API ends up as training data. Is that right, and does it matter if we use computer use?**

That assumption is wrong for commercial products. When you use offerings such as Claude for Work or the Anthropic API, which is where the computer use beta is available, Anthropic does not use your Inputs or Outputs to train its models. There are two exceptions. One is material that you explicitly report to Anthropic. The other is when you have otherwise opted in to training, for example through the Development Partner Program. This answer covers commercial products only; consumer plans such as Claude Free, Pro and Max are addressed separately.